Uploading a file to the Claude Platform and then pointing to it from a request became possible on May 22, 2025. A reference to the uploaded file worked in the Messages API and also in the code execution tool, so a developer could make use of it in either one. The feature that handles these uploads is the Files API, which Anthropic released as a beta.